`message_start`, `message_delta` and `message_stop` are the message-level Server-Sent Events of a Claude Messages API stream, and each carries different data. The opening `message_start` includes the message `id`, which begins with `msg_`. Near the end, `message_delta` reports `delta.stop_reason`, for example `"end_turn"`, together with `usage.output_tokens`. Directly after it comes the final `message_stop`, which holds nothing beyond its type.

```
event: message_delta
data: {"type":"message_delta","delta":{"stop_reason":"end_turn"},"usage":{"output_tokens":12}}

event: message_stop
data: {"type":"message_stop"}
```